A nurse has three job offers and has started and deleted several long messages trying to lay out the choice. Writing it down is not helping. Anthropic describes this kind of difficulty directly: "Some problems you can't type your way through." In its July 23, 2026 announcement, Anthropic presented voice mode, the spoken-conversation feature of the Claude apps, as a sounding board for such problems. It named four purposes: practicing for an important pitch meeting, deciding between multiple offers, reviewing one's own process out loud, and brainstorming new ideas. The nurse's dilemma matches the second. She can tap the sound wave icon in the Claude mobile app and describe the offers aloud, taking turns with Claude, which listens, pauses to think, and then responds.